### How do I put our own encryption key on the EFS workspace?

*Our key is created and validated. I stopped before attaching it, as instructed. Now where does it go when I create the workspace by API? I'm on Java.*

It goes in the creation request itself. A company that uses a customer-managed key sets `external_key_id` in the Claude Platform Admin API request that creates its Enterprise Frontier Safeguards (EFS) workspace. The spelling differs by SDK language:

- Java: `externalKeyId`
- PHP: `externalKeyID`
- C# and Go: `ExternalKeyID`

Java ends in a lowercase `d`, while PHP, C# and Go use `ID`. The same request also sets `safeguards_storage` and `transcripts_storage` to your bucket.

Check the value before you send it, because attaching a customer-managed key is permanent. Keys are optional, so a company without one doesn't set this field.